Four actions, in order, isolate a self-hosted Agent Proxy in Claude Code whose files, Kubernetes Secrets, or cloud identity may be exposed. Every environment secret goes through the procedure for a suspected compromise, with one change: new runners wait until later. The Agent Proxy key is revoked next, the old proxy is shut down, and its cloud identity loses its access. Together these make up the "cut off the old proxy" step, which comes before rotating credentials and setting up a new proxy.